Deleting a Claude Tag session through the Compliance API halts whatever Claude is doing in that session, and any output not yet saved is lost. For sessions in a self-hosted environment, files left on the organization's runners stay there, and the organization has to delete them itself. Work the session hasn't pushed can be lost. The delete endpoint is in beta and is available on the Enterprise plan with the Compliance API enabled.